**Q: My business isn't in the US. I assume the hiring-screener skill in Anthropic's Small Business plugin will still list an I-9 and W-4 for my new hire?**

No. The paperwork group of the skill's onboarding checklist calls for the country's own right-to-work and tax-withholding forms. In the US those are the I-9 with supporting documents and the W-4 with its state equivalent. Elsewhere the skill has Claude substitute local equivalents according to `Country` in the `## Business context` block.

The rest of the paperwork group is the offer letter, employment agreement, direct deposit, emergency contact, any policy acknowledgments, and role-specific items. Examples of role-specific items are a driving record consent for a driving role and certification copies where the work requires them.